`ANTHROPIC_GOOGLE_CLOUD_WORKSPACE_ID` supplies the workspace ID to `Anthropic::GoogleCloudClient`, and passing `workspace_id:` to the constructor is the other way to provide it. That client is how the Anthropic Ruby SDK supports Claude Models on Google Cloud (Anthropic managed). It is in beta, ships in the main `anthropic` gem, and needs the `googleauth` gem.

```ruby
client = Anthropic::GoogleCloudClient.new(workspace_id: "your-workspace-id")
```